**Our Claude agent drafts customer replies, so surely output is where most of the tokens go?**

In a tool loop without compaction, input can account for nearly all of them. The Claude Cookbook tutorial on automatic context compaction (November 24, 2025) measured a `claude-sonnet-4-6` support agent on the Anthropic Python SDK's beta tool runner, with the history never summarized. That agent also drafted customer responses, yet each turn's output was only 56 to 372 tokens, while each turn's input ranged from 1,537 to 9,475 tokens. Across 37 turns and 5 tickets, the totals were 204,416 input tokens and 4,422 output tokens. To check your own split, compare `message.usage.input_tokens` with `message.usage.output_tokens` on each message the runner yields.